**Decision guide: picking a multi-agent coordination pattern**

Anthropic's advice for choosing a coordination pattern is to start with the simplest one that could work, observe where it struggles, and evolve from that point. It says it has seen teams choose by what sounds sophisticated instead of by fit. These questions map a problem onto the five patterns in its April 2026 article.

**Is output quality critical, and can the evaluation criteria be stated explicitly?** Consider generator-verifier, where one agent produces and another checks. It is effective for fact-checking, rubric-based grading, compliance verification, code generation (one agent writes code while another writes and runs tests), and any domain where a wrong output costs more than another generation cycle. Check first that verifying is a separable skill from generating. When judging a creative approach is as hard as producing it, the verifier may not reliably catch problems.

**Does the task decompose clearly into bounded subtasks?** Consider orchestrator-subagent.

**Are the subtasks parallel, independent and long-running?** Consider agent teams. A coordinator spawns worker agents as independent processes, and these teammates take tasks from a shared queue, carry them through multiple steps autonomously, and signal when done. Anthropic's example is moving a large codebase to a new framework: each teammate migrates a service, and the coordinator collects the migrations and runs integration tests across the full system.

**Is the work an event-driven pipeline with a growing agent ecosystem?** Consider a message bus.

**Is the work collaborative, with agents building on each other's findings?** Consider shared-state.